Desktop scheduled tasks are Claude Code's way of running recurring work on your own machine, where they have direct access to your local files and tools. This distinguishes them from cloud scheduled tasks, which run in the cloud. A third option, the `/loop` command, repeats a prompt within a Claude Code CLI session and is meant for quick polling.